item, a Claude marketplace listing for working with CRM (customer relationship management) data, supplies Claude with tools for notes and tools for tasks. Its three note tools are `create_note`, `edit_note`, and `search_notes`. Its four task tools are `search_tasks`, `create_task`, `update_task`, and `delete_task`. Both groups include a search tool and a create tool.